Jonas consults for a manufacturer that uses Claude through Microsoft Foundry. He has been measuring maintenance-manual prompts by pasting them into a word counter, which says little about tokens. Claude's beta token-counting endpoint gives the actual figure for messages, system prompt and tools, and it does so without creating a Message.

On Microsoft Foundry, the resource name forms the start of the host, the path includes `/anthropic`, and the key travels in a header called `api-key`:

```bash
curl https://$ANTHROPIC_FOUNDRY_RESOURCE.services.ai.azure.com/anthropic/v1/messages/count_tokens \
    -H 'Content-Type: application/json' \
    -H 'anthropic-version: 2026-10-21' \
    -H "api-key: $ANTHROPIC_FOUNDRY_API_KEY" \
    -d '{"model": "claude-opus-5-5",
         "messages": [{"role": "user", "content": "List the pump inspection steps"}]}'
```

Jonas sets `ANTHROPIC_FOUNDRY_RESOURCE` and `ANTHROPIC_FOUNDRY_API_KEY` first, then reads `input_tokens` from the JSON that comes back.